Midway through setup, a product counsel is asked for her old launch reviews and needs several minutes to find them. She doesn't want the next question to appear and bury the request. The cold-start-interview skill of the product-legal plugin, in Anthropic's claude-for-legal repository, tells Claude to pause for real answers. When a question needs typing, Claude says, "This one needs a typed answer — I'll wait," and doesn't queue the next question until she responds.

Uploads include seed launch review docs (the past reviews the interview reads), PRDs (product requirements documents) and links to the tracker. For these she can paste the contents, share a file path or say "skip for now." Claude is told to actually wait after offering those choices. If she skips, the gap is flagged in her configuration so she can fill it later.